`IZoomVideoSDKShareAction` controls subscription to a remote share in the Zoom Video SDK for Windows, and the app receives it in the `onUserShareStatusChanged` callback. The Zoom plugin's Windows API reference lists these methods, where an HWND is the window that the share is drawn into:

| Method | Returns | Purpose |
|---|---|---|
| `subscribe()` | `ZoomVideoSDKErrors` | Subscribe to share |
| `unSubscribe()` | `ZoomVideoSDKErrors` | Unsubscribe |
| `subscribeWithView(hwnd, aspect)` | `ZoomVideoSDKErrors` | Render share to HWND |
| `unSubscribeWithView(hwnd)` | `ZoomVideoSDKErrors` | Stop rendering |
| `getShareCanvas()` | `IZoomVideoSDKCanvas*` | Get share canvas |
| `getSharePipe()` | `IZoomVideoSDKRawDataPipe*` | Get raw share pipe |
| `getShareType()` | `ZoomVideoSDKShareType` | Screen, window and so on |